The manager of a garden supply store notices that a glazed planter is down to three units, and she assumes it belongs on the next order. It hasn't sold in weeks, although it has been in stock. A pallet of potting mix is also already on its way.

The restock skill in Anthropic's Small Business plugin gives Claude two rules for this. First, it must not reorder a zero-velocity item, meaning one with no sales. Such items go on a separate slow-mover list with the cash tied up in them. Second, it must not size a reorder without subtracting what is already inbound, because double-ordering a slow item buries cash for years.

So the planter stays off the buy list, and the incoming potting mix is deducted before any new quantity is proposed.